"Do I really have to write back to the ones I'm not hiring?" asks Tom, a roofing contractor in a mid-size town who has just filled a crew opening.

Anthropic's Small Business plugin answers yes through its hiring-screener skill, which treats replying to every applicant as reputation management for a small business, not courtesy. A candidate who never heard back tells people. In a trade in a mid-size town, the skill says, that story reaches the exact person the owner wants to hire next year.

The skill adds that replying is cheap. Three drafted messages cover the entire field of applicants: an invitation to interview, a hold for strong candidates who are not first in line, and a decline. Tom needs those three texts and a sorted list of names, with each applicant matched to one of them.